**New to ClickHouse here, and my app runs on Node.js. Is there a Claude skill that helps me write code against the client library?**

The ClickHouse Best Practices plugin in Claude's marketplace includes one called `clickhouse-js-node-coding`. Its job is to write idiomatic application code with the ClickHouse Node.js client, whose package name is `@clickhouse/client`. The skill's description says to use it whenever a user is building against that client, and it puts emphasis on the word "building". Configuring the client and pinging are two of the activities it gives as examples. If your first task is to set up `@clickhouse/client` in your Node.js application, that is a case the skill names directly.